Before a client meeting, a strategy consultant has to brief his team on a market that none of them has worked in, and he would prefer to draw on material from industry experts over whatever a general search turns up. The Third Bridge plugin for Claude, available in the Claude marketplace, lets users query Third Bridge's Library, the company's collection of expert content and data. Third Bridge calls this Library "best-in-class" and "substantial", and it presents querying the Library as a way to extract high-quality, reliable information. Those descriptions are Third Bridge's own. The consultant adds the plugin through the "Add to Claude" link on its marketplace listing, and his market questions can then be put to the Library as queries.